**SimpleDirectoryReader for the Uber and Lyft 10-K filings**

`SimpleDirectoryReader`, from `llama_index.core`, loads the PDFs in the Claude Cookbook's SubQuestionQueryEngine recipe (March 1, 2024), which runs LlamaIndex in Python with Claude Opus 5.5. Each file is read by its own call, using `input_files` and `.load_data()`. The sample data is the pair of 2021 10-K SEC filings from Uber and Lyft, which load as 307 and 238 pages respectively.

```python
from llama_index.core import SimpleDirectoryReader
lyft_docs = SimpleDirectoryReader(input_files=["lyft_2021.pdf"]).load_data()
uber_docs = SimpleDirectoryReader(input_files=["uber_2021.pdf"]).load_data()
```